An operations lead at a wholesale distributor needs to add new buyers to the books, retire accounts that stopped ordering, and set up a new tax code. She also expects odd record types that no single-purpose tool would name, and sometimes many changes at once.

Meridian Connector for QuickBooks, a plugin on the Claude marketplace that works with QuickBooks Online, lists tools for both kinds of need. For customers it has `create_customer` and `deactivate_customer`, and for tax setup it has `create_tax_code_with_rates`. Alongside these sit four generic entity tools, whose names refer to an entity rather than to a specific record type such as a customer: `create_entity`, `describe_entity`, `delete_entity` and `batch_entity_operations`. The last one carries "batch" in its name, and it is the one to look at for grouped changes.